**Q: How do I tell the browser tool in the Claude Messages API to scroll down a page? What goes in the input?**

The `scroll` tool in the Claude Messages API's browser toolset scrolls at a position in the viewport. Its input, `BrowserScrollInput`, needs two things: a `scroll_direction` and a `target`. The direction is one of `"up"`, `"down"`, `"left"` or `"right"`. The target must be a coordinate target (`BrowserCoordinateTarget`), meaning an `x`/`y` point in viewport pixels; an element reference does not qualify for this tool. This input scrolls down at a point 400 pixels from the left edge and 300 from the top:

```json
{
  "scroll_direction": "down",
  "target": {"type": "coordinate", "x": 400, "y": 300}
}
```

The fields `scroll_amount` and `tab_id` are optional additions.